**Q: I thought only a Core Maintainer could sponsor a new MCP Maintainer, and that their sponsorship settled it. Have I got that wrong?**

Yes, on both counts. In the Maintainer nomination checklist of SEP-2148, "MCP Contributor Ladder" (created 2026-01-15, status Final), the sponsor must be a Maintainer or a Core Maintainer, so an existing Maintainer qualifies. Sponsorship is also separate from approval: Core Maintainers must approve the nomination. The Model Context Protocol checklist additionally names the nominee and a specific scope area. These are the relevant lines:

```
**Nominee:** [GitHub handle]
**Scope:** [Specific area]
**Sponsor:** [GitHub handle, must be Maintainer or Core Maintainer]

**Core Maintainer Approval:**
- [ ] Approved by Core Maintainers
```

The full checklist also has a requirements list. SEP-2148 reflects the design as accepted, without later changes.